A Claude agent, meaning a Claude API application where Claude is given tools and chooses how to use them, can recognize when it lacks information it needs. In Claude Academy's example with datetime tools, a user asks "When does my 90-day warranty expire?" Claude responds by asking when the item was purchased, and it calculates the expiration date only after getting that answer.